**`audiences` in the `auth.issuers` entry**

The `audiences` of a self-hosted Claude Managed Agents deployment's `auth.issuers` entry matter when one authorization server both accepts workload authorization grants (the JWTs traded for agents' access tokens) and issues the deployment's single sign-on tokens. In that case, the administrator gets those `audiences` values and keeps them out of agents' tokens. Otherwise, an MCP server could call the deployment's API.